**Question:** Should I have renamed my environment variables and request headers when the developer platform took on the Claude name? I never did, and now I'm nervous.

**Answer:** You were right to leave them alone. When Anthropic unified its developer offerings under the Claude brand on September 16, 2025, the developer interfaces didn't change. API endpoints, headers, environment variables, and SDKs all remained the same, and existing integrations continued working without any changes. What did change was naming and URLs across the platform and documentation. Anthropic Console became Claude Console, for example, and Anthropic Docs became Claude Docs. The rebrand affected your bookmarks and internal links, and it required no edits to your configuration or client code.